**Q: Syntax for `otlp_resource_attributes` in Claude for M365? And can I override `service.name`?**

This key, which adds custom attributes to the OpenTelemetry resource of the add-in's spans and log records, takes one string of comma-separated `key=value` pairs:

```text
enduser.id=alice@example.com,team.name=platform
```

A value cannot contain a comma. The add-in ignores any pair with an empty key or an empty value.

You can override `service.name`. When one of your keys matches a key the Claude for M365 add-in already sets, your value replaces the add-in's, so your own `service.name` takes the place of the fixed value `office-agent`. None of this applies when users sign in with a Claude account, because the add-in then ignores the key.